**Deciding which desktop action Claude asked for**

To route a computer use call to the right handler, an agent loop needs the action's name. With `computer_20251124`, the block was named `computer` and the action sat inside `input`. A click at the same point now arrives like this:

```json
{
  "type": "tool_use",
  "id": "toolu_01A9r5kQm2LxWc7vT3nZ4bJs",
  "name": "left_click",
  "toolset_name": "computer",
  "input": { "coordinate": [500, 300] }
}
```

No `action` key is present, though `coordinate` and the remaining input fields are unchanged. Under Claude's `computer_toolset_20260801`, the routing key is the pair `name` and `toolset_name`.